For the test suite of a veterinary clinic's appointment agent, a developer is building a fake server that imitates how Claude Managed Agents handles individual stored secrets. She copied the routes she had already written for the containers and assumed that the set was complete.

It is one short. In the Managed Agents API (beta), a credential is a single secret inside a vault, and credentials have seven operations. All paths begin with `/v1/vaults/{vault_id}/credentials`:

- CreateCredential: `POST` on that path.
- ListCredentials: `GET` on that path.
- GetCredential: `GET /{credential_id}`, which gets metadata.
- UpdateCredential: `POST /{credential_id}`.
- DeleteCredential: `DELETE /{credential_id}`.
- ArchiveCredential: `POST /{credential_id}/archive`.
- McpOauthValidate: `POST /{credential_id}/mcp_oauth_validate`.

The first six mirror the six operations on vaults. McpOauthValidate, which validates an MCP OAuth credential, is the route that her fake server lacks.